**Three fields that hold a credential's `id`**

`credential_id`, `injected_credential_id` and `cascade_trigger_credential_id` each hold a Claude Tag Bundle credential's `id`, on different Activity Feed events:

| Field | Events |
| --- | --- |
| `credential_id` | `ccr_agent_proxy_credential_created`, `ccr_agent_proxy_credential_updated`, `ccr_agent_proxy_credential_deleted` |
| `injected_credential_id` | `ccr_agent_proxy_rule_created`, `ccr_agent_proxy_rule_updated` for a credential |
| `cascade_trigger_credential_id` | `ccr_agent_proxy_rule_deleted` for a credential deleted with the API |

The API in the last row is the Claude Tag API, a beta for Claude Enterprise organizations.